Per request or per agent: where Model Context Protocol (MCP) servers are specified depends on the Claude Platform product. Sending `mcp_servers` with a corresponding `mcp_toolset` in `tools` on every call is the Messages API pattern, using the beta MCP connector. Declaring the servers on the agent, while each session references a vault for its credentials so that the agent definition holds no secrets, is the Managed Agents pattern.